A lab technician who codes on the side has an MCP server for her instrument logs that starts from the command line. She wants her agent to use it and would like to know the least she has to write.

The fitting type in the TypeScript Agent SDK is `McpStdioServerConfig`, one of the four shapes that an MCP server configuration can take. Its only required field is `command`, a string. Everything else is optional: `type: "stdio"`, `args` (an array of strings), `env` (a `Record<string, string>`), `timeout` (a number) and `alwaysLoad` (a boolean).

Her server needs a script path and one environment variable, so she adds those two fields:

```typescript
options: {
  mcpServers: {
    logs: {
      command: "node",
      args: ["./logs-server.js"],
      env: { LOG_DIR: "./runs" }
    }
  }
}
```

She leaves out `type`, which this shape permits.